**Q: My agent runs on Claude Opus 5.6. After tool results come back, I append a `role: "system"` update to `messages`, and sometimes the model acts as if it never saw it. Any fix?**

Say where the message comes from. Claude Opus 5.6 might ignore a mid-conversation system message (an operator instruction appended to `messages[]` in the Claude API) that follows tool results, unless the message names its source.

Begin your application's own text with a line identifying the origin, then give the update:

```json
{"role": "system", "content": "This app received the following while you were working. <your update>"}
```

That opening sentence is one suitable wording; what counts is that it names the source. The feature needs no beta header on Claude Opus 5.6.